An engineering manager notices that a bot identity in his Anthropic organization was changed recently. He wants to learn who made the change before he asks around the team.

If the identity is managed with the `anthropic_service_account` resource of the Anthropic Terraform provider (public beta), three read-only String attributes record this. `created_by_actor_id` holds the tagged ID of the actor that created the service account, the provider's term for a named non-human identity. `updated_by_actor_id` holds the tagged ID of the actor that last updated it, and `archived_by_actor_id` holds the tagged ID of the actor that archived it. Each tagged ID is prefixed `user_` or `svac_`. For a recent change he checks `updated_by_actor_id`, keeping in mind that it names the actor behind the last update, and pairs it with `updated_at` to see when that update happened.